**When Claude Code has fewer replacement models to choose from**

Claude Code reacts to a model being disabled mid-session on Amazon Bedrock by switching the session to another model so that work can continue. In one situation, a model your account can invoke still might not qualify as the replacement, because the candidate must also be supported by the session's mode on Amazon Bedrock. That limit applies to sessions in auto mode, where unsupported models are never the target of the switch.